**xTiles for Claude: An Introduction**

xTiles is a plugin in the Claude marketplace, found at claude.com/marketplace/plugins/xtiles. Its tagline is "Projects that keep Claude in context," and it is installed through the "Add to Claude" link on that page.

The marketplace listing describes movement in two directions between a Claude conversation and an xTiles project.

The first direction runs from chat to project. According to the listing, any conversation can be turned into a "living xTiles project." Four kinds of material are named as its contents: the next move, decisions, risks and open questions. The listing describes the project as "always up to date."

The second direction runs from project to chat. The listing says that any project can be pulled back into a conversation along with its current state, "so the next conversation starts where the work left off."

The plugin lists 24 tools, and every tool name begins with the prefix `xtiles_`. Together they cover nine kinds of object: projects, views, tiles, planners, tasks, workflows, collections, page layouts and users. Each name continues with a verb after the prefix. Ten tools use `get`, seven use `create`, three use `list`, two use `search`, one uses `update` and one uses `delete`. Two names line up with the two directions above: `xtiles_create_project_from_markdown` for building a project and `xtiles_get_project_content` for reading one.